A document-scanning bureau reaches Claude through Amazon Bedrock, with extra safeguards on its internal invoice-sorting pipeline. A new product for medical offices leads a developer to schedule HIPAA readiness as an unrelated ticket.

The two are linked. HIPAA readiness needs a Business Associate Agreement (BAA) with Anthropic. With a BAA, Enterprise Frontier Safeguards (EFS), which is in beta, is not currently available on Amazon Bedrock. The same holds for Claude Models on Google Cloud (Google managed).

Because the bureau already uses EFS on Bedrock, it should ask its Anthropic account team before turning on HIPAA readiness. The developer marks the ticket as blocked, describes the invoice pipeline's EFS use on Bedrock to the account team, and waits for their answer before changing anything.